When a user's own hiring document and a skill's reference file disagree about layout, one of them has to lead, and here the user's document does. The reference file, which the skill keeps for each phase of writing, serves only to check what might be absent. Anthropic's Small Business plugin words this in its job-post-builder skill as follows: "The user's format is the source of truth. The reference file is a checklist, not an override."